**Making a Python call exit early on malformed input**

Halting a Claude API call as soon as a claim record proves unparseable takes two matching pieces in Anthropic's Python SDK. Append an instruction to the system prompt that names a literal token to emit on malformed input, then pass that same token in the `stop_sequences` list of `client.messages.create`. In this example `MEMO_SYSTEM` is the base system prompt, `bad_input` is the user message and `MODEL` is the model name.

```python
system = MEMO_SYSTEM + (
    "\n\nIf the claim record is malformed or unparseable, emit the literal "
    "token <CANNOT_REVIEW> immediately and stop."
)

r = client.messages.create(
    model=MODEL,
    max_tokens=4096,
    stop_sequences=["<CANNOT_REVIEW>"],
    system=system,
    messages=[{"role": "user", "content": bad_input}],
)
```